**Q: We sent in our copyright application last week. I'm assuming that a pending application isn't the same as being registered when it comes to suing in US federal court. Is that correct?**

Yes. As the infringement-triage skill in Anthropic's claude-for-legal ip-legal plugin sets it out, 17 U.S.C. § 411 requires registration (or preregistration) as a precondition to filing a copyright infringement action in US federal court. The skill cites *Fourth Estate Public Benefit Corp. v. Wall-Street.com, LLC*, 586 U.S. 296 (2019), for the rule that registration means actually issued, not just applied for. In copyright mode, the skill tells Claude to flag the work's registration status and, if the work is not registered, to flag the practical bar on filing.